`write_group_ids` is an optional array of strings on the `claude_artifact_sharing_updated` activity, which the Claude API returns from GET `/v1/compliance/activities` when an artifact's sharing settings are updated. It lists the admin-managed groups, given as `rbac_group_…` identifiers, whose members hold edit access to the artifact after the change. The array reflects standing grants in the same way as `read_group_ids`, so a group appears in it even when that group's access was not what changed. When no group holds edit access, the array is empty.